The `enabled` setting, spelled `Enabled` in C# and Go, turns Claude on in an approved Slack channel when the channel is set up with the value `true`. Setup is done through the Claude Tag API, which is in beta (header `experimental-claude-tag-2026-10-21`) and available to Claude Enterprise organizations only. A channel that was set up earlier can go through the same step. Its other Claude Tag settings are kept as they are.